**The `SERVERS` environment variable for basic-host**

`SERVERS` is the environment variable that connects basic-host to a specific server. basic-host is the test host for MCP Apps (interactive UIs for Model Context Protocol servers) in the `modelcontextprotocol/ext-apps` repository. The value is a JSON array of URLs, passed inline with `npm start` from `ext-apps/examples/basic-host/`.

macOS/Linux:

```bash
SERVERS='["http://localhost:3001/mcp"]' npm start
```

Windows PowerShell:

```powershell
$env:SERVERS='["http://localhost:3001/mcp"]'; npm start
```